A backend engineer porting an agent chat app to her own server wants to know which endpoints the browser calls and what each one does upstream. In the assistant-ui quickstart for Claude Managed Agents, from Anthropic's claude-quickstarts repository, six server routes sit between the browser and the API.

The sidebar uses `/api/sessions` to list, create and archive against `/v1/sessions`, and `/api/sessions/{id}/events` to replay a session from `/v1/sessions/{id}/events`. The thread opens `/api/sessions/{id}/stream` first, an SSE connection to the session event stream. `/api/sessions/{id}/messages` sends a `user.message` event. `/api/sessions/{id}/confirm` sends a `user.tool_confirmation` when someone clicks Allow or Deny on a parked shell command. `/api/sessions/{id}/files` handles uploads through the Files API plus `resources.add`.